**Self-test: reading a Claude Managed Agents program in Python**

Study this Python SDK program for Claude Managed Agents (beta), where `environment` and `task` are already defined, and then answer the questions.

```python
agent = client.beta.agents.create(
    name="Task Runner",
    model="claude-opus-5-6",
    tools=[{"type": "agent_toolset_20260401"}],
)

session = client.beta.sessions.create(
    agent={"type": "agent", "id": agent.id, "version": agent.version},
    environment_id=environment.id,
)

with client.beta.sessions.events.stream(session.id) as stream:
    client.beta.sessions.events.send(
        session.id,
        events=[{"type": "user.message", "content": [{"type": "text", "text": task}]}],
    )
    for event in stream:
        if event.type == "session.status_idle":
            break
```

**1. Which call chooses the model?** `client.beta.agents.create` does. The model and the system prompt keep the fields that they have in the Messages API, but they are set on the agent definition.

**2. What does the session need in order to start?** It takes an `agent` object with `type`, `id`, and `version`, plus an `environment_id`.

**3. Which comes first, sending or streaming?** The stream opens first. The `user.message` event goes out from within the `with` block, and iteration continues until an event of type `session.status_idle` appears.

**4. What could replace `claude-opus-5-6`?** Any other supported model could. The remaining Opus options are `claude-opus-5-5`, `claude-opus-5`, `claude-opus-4-8`, `claude-opus-4-7`, `claude-opus-4-6`, and `claude-opus-4-5-20251101`. The Sonnet options are `claude-sonnet-5-6`, `claude-sonnet-5-5`, `claude-sonnet-5`, and `claude-sonnet-4-6`. For Haiku there are `claude-haiku-5-5` and `claude-haiku-4-5-20251001`. Fable is represented by `claude-fable-5-2`, `claude-fable-5-1`, and `claude-fable-5`, and Mythos by `claude-mythos-5-2`, `claude-mythos-5-1`, `claude-mythos-5`, and `claude-mythos-preview`.